**Decision guide: where to ask Claude in Claude Tag**

Claude Tag lets you ask Claude for work in a public channel, a private channel, or a direct message (DM). The choice turns on who should see the result.

| Situation | Where to ask |
|---|---|
| You want Claude to use the team's tools on work that others can see, correct, and continue | Public channel |
| The work involves restricted information | Private channel |
| Only you should see the work | DM |
| More than one place would do | Public channel |

The last row follows from how learning spreads: what Claude picks up in a public channel helps every member of that channel. The middle rows follow from visibility, since everyone in a public channel sees what Claude does there.

**What if the request needs your own calendar or inbox?** You may not have to leave the channel. Personal connectors are the tools you set up in your own Claude account, such as a calendar, inbox, or issue tracker. Where the feature is available to your organization, Claude can use them when a request you make in a channel needs them, as in `@Claude add Thursday's launch review to my calendar`.

Weigh visibility again before doing this, because Claude's reply is posted for the whole channel like any other. Claude prompts you first. If you answer Allow, it posts responses directly, after checking each one and holding back those that look sensitive until you review them. That check can miss things. When the result is something only you should see, the DM remains the place for it.